**Two thinking blocks in a row: can I drop just one?**

*One assistant turn from the Claude API contains two `thinking` blocks back to back. I'm trimming oldest first, so can I cut the first and keep the second?*

Don't split them. The preserved-thinking check, which validates thinking blocks when you replay them, checks thinking blocks together when they sit in the same turn with no other block between them. Leave out all of them or none of them. Trimming from the start or end of the history is allowed in general, but your trimming code should treat each group of adjacent thinking blocks as a single unit. For your turn, that means either sending both blocks back or removing both.